# Scenario: A Team Plan Owner Brings In Outside Collaborators

Priya owns a doc artifact in a Claude Team organization and wants two freelancers involved, one to read it and one to revise it. Email invitations are in beta, and inviting outsiders requires "Email invitations outside your organization" to be on in Organization settings > Artifacts. Team plans have it on by default, so she can proceed. On Enterprise it would start off, and an Owner there could instead enable "Email invitations within your parent organization," which covers only colleagues in the company's other organizations. With a HIPAA-ready configuration, Owners and Primary Owners can't turn on either setting.

The reader gets Viewer, the level for opening the artifact and reading its comments. Even as an outsider, he can export most shared docs as Word, PDF, Markdown, HTML or plain text. At Viewer level, downloading the files an artifact offers is for people in Priya's organization, on most artifacts. Commenter would add commenting and those downloads.

The reviser gets Editor, which is everything in Commenter plus making changes. Contributor wouldn't fit: that Team and Enterprise level changes an artifact's data and not the artifact itself, and it's available only for artifacts that store shared data.

Editor has one more consequence. On Team and Enterprise plans, anyone who can edit an artifact can also invite people to it, including editors from outside the organization. If the reviser invites someone or changes an invited person's access, Priya is notified as the owner.